Samira locked down her Python script perfectly: root owns it and every parent folder. A colleague on the biotech firm's Mac team then noticed that its first line pointed to a Python copy that any scientist could replace.

That gap is real for `sessionStatusLine` (since version 4.4212.0), the Claude Desktop on 3P (third-party mode) key that runs a program and shows its first line above the message box. Claude does not check the interpreter named on a script's `#!` line, so the administrator has to keep the interpreter out of users' reach too.

There is a second opening. An interpreter can also load code from the user's folders. Samira can start Python isolated:

```python
#!/usr/bin/python3 -I
print("Research workspace")
```

The alternative is to point `command` at a compiled program instead of a script.